**`response.rewindFiles()` during the stream (TypeScript)**

`rewindFiles()` is a method on the object that `query()` returns in the TypeScript Claude Agent SDK. Called inside the `for await` loop with a checkpoint UUID (the UUID of a prompt that started a turn), it restores tracked files immediately, after which you `break`. The options turn on checkpointing, auto-accept file edits, and request the UUIDs through `replay-user-messages`. `yourRevertCondition` is an undefined placeholder for your own check.

```typescript
const response = query({
  prompt: "Refactor the authentication module",
  options: {
    enableFileCheckpointing: true,
    permissionMode: "acceptEdits" as const,
    extraArgs: { "replay-user-messages": null }
  }
});

let safeCheckpoint: string | undefined;

for await (const message of response) {
  if (message.type === "user" && "isReplay" in message && message.isReplay && message.uuid) {
    safeCheckpoint = message.uuid;
  }
  if (yourRevertCondition && safeCheckpoint) {
    await response.rewindFiles(safeCheckpoint);
    break;
  }
}
```